**Background that matters to only some Claude chats**

People who work with Claude are likely to have information that helps in certain conversations and is beside the point in others. Putting it in global instructions would include it in every chat, where it takes up room regardless of the topic. A better fit is storage that Claude keeps organized and draws from only when the material is relevant. Claude does this with folders of files, reading a file when the task needs it (a Claude project differs, since all its files can be read in every chat).